**In PHP, how can I log which tools Claude called separately from what it said?**

Check the class of each content block. The PHP SDK's tool runner (beta) is created with `$client->beta->messages->toolRunner(...)` and yields Claude's messages in a `foreach`. A `BetaTextBlock` carries prose in `$block->text`, and a `BetaToolUseBlock` carries the called tool's name in `$block->name`. Here `$getWeather` and `$calculateSum` are `BetaRunnableTool` objects you've already defined:

```php
use Anthropic\Client;
use Anthropic\Beta\Messages\BetaTextBlock;
use Anthropic\Beta\Messages\BetaToolUseBlock;
use Anthropic\Messages\Model;

$client = new Client();

$runner = $client->beta->messages->toolRunner(
    maxTokens: 1024,
    messages: [
        ['role' => 'user', 'content' => "How's the weather in Oslo? What's 19 + 4?"],
    ],
    model: Model::CLAUDE_OPUS_5_6,
    tools: [$getWeather, $calculateSum],
);

foreach ($runner as $message) {
    foreach ($message->content as $block) {
        if ($block instanceof BetaTextBlock) {
            echo "Said: {$block->text}\n";
        } elseif ($block instanceof BetaToolUseBlock) {
            echo "Called: {$block->name}\n";
        }
    }
}
```

The runner executes the requested tools itself, so this loop only prints.